A prompt for the flexible `to_json` tool, used for structured data extraction with Claude on Amazon Bedrock, should be very explicit about the structure you want back. The tool is generic and its schema accepts any object, so the schema carries none of the task's exact requirements. Those requirements are specified in the prompt. For an article, that means listing fields such as `title`, `author` and `topics`, each with its type and a short description.